A telecom operator has Claude Enterprise, and its engineers sign in to Claude Code with their claude.ai accounts. A data engineer wants their activity in the company warehouse, but her script, which uses a Console Admin API key against `/v1/organizations/usage_report/claude_code`, shows none of them.

She is calling the Claude Code Analytics API, which leaves out usage from subscription sign-ins because that usage belongs to the claude.ai organization. The interface that fits is the Claude Enterprise Analytics API. It reports Claude Code activity for Claude Enterprise organizations, including the claude.ai users her script cannot see.

Switching also means changing credentials: the Claude Enterprise Analytics API takes an Analytics API key instead of an Admin API key. It is available only to Claude Enterprise organizations. A company on another plan, such as Team, cannot use it and needs a different route, for example OpenTelemetry export.